# Self-check: four Resumable Messages scenarios, with answers

Resumable Messages is a beta feature (header `resumption-2026-10-08`) in which a Claude turn can pause and be continued with a resumption token. Decide what you would do before reading each answer.

**1. A team calls Claude through Amazon Bedrock (bedrock-runtime) with Converse and wants to enable the feature.**

On bedrock-runtime the feature works through InvokeModel only, so the team has to move off Converse. Neither bedrock-runtime nor Amazon Bedrock offers it in AWS GovCloud. The other platforms with the beta are the Claude API, Claude Platform on AWS, Microsoft Foundry, and Claude Models on Google Cloud (Anthropic managed and Google managed).

**2. On a message thread, a turn ends before any block is complete, and you decide not to resume it. Do you delete the turn from your copy of the conversation?**

No. The turn's `assistant` message stays in your copy, with empty `content`.

**3. The Claude SDK is resuming automatically, and its third request of the turn fails. How do you continue from the second pause?**

You can't. The call gives you the failed request's error and no token, so the turn must be started again.

**4. Two continue requests on different threads fail: one with a 429, one with an `error_code` that starts with `thread_`. Is the handling the same?**

It differs. The 429 belongs with 5xx errors and `resumption_` codes under Resumable Messages troubleshooting. The `thread_` code follows the thread error table. Should that path produce a newer response, process it as the turn's next response and, if it paused, continue with its token.